# SDK tiers in the Model Context Protocol

SEP-1730, titled "SDKs Tiering System", is a Standards Track proposal for the Model Context Protocol (MCP). Inna Harper and Felix Weinberger wrote it, and it was created on 2025-10-29. It sorts MCP SDKs into three tiers, using objective, measurable criteria for feature support, maintenance commitments and quality standards.

The proposal answered three difficulties that users had when choosing an SDK. No standardized way existed to learn which SDKs supported a given MCP feature, such as OAuth, sampling or transports. How far maintainers had committed to bug fixes, security patches and feature updates was unclear. Users also could not see when an SDK would support a new protocol version.

The three tiers are:

- **Tier 1, "fully supported".** The SDK implements the full protocol and is well supported.
- **Tier 2, "commitment to be fully supported".** The SDK is an established implementation that is actively working toward full protocol support.
- **Tier 3, "Experimental".** The SDK is early-stage or specialized and is exploring the protocol space.

Tier 3 is described by characteristics, where the other two tiers have requirements. An Experimental SDK gives no guarantee of feature completeness, needs no stable release and commits to no timeline for updates. It may concentrate on particular use cases or experimental features, and a niche implementation may remain at this tier.

SEP-1730 has Final status, and it is preserved as a historical record of the design as accepted. Protocol changes made after finalization are not reflected in it, so the current MCP specification and its changelog are the authority on requirements.